**`USING SCOPE`, `WITH SECURITY_ENFORCED` and `FOR UPDATE` in SOQL**

`USING SCOPE` is an optional clause in Salesforce's SOQL query language that accepts `everything`, `mine`, `mine_and_my_groups`, `my_territory`, `team` or `delegated`. `WITH SECURITY_ENFORCED` enforces field-level and object-level security, and it throws an error if the user cannot see a field that the query references. `FOR UPDATE` locks the returned rows for the transaction, though the Salesforce reference in Anthropic's claude-tag-plugins repository describes it as rarely useful over REST.

```
SELECT Id, Name FROM Account USING SCOPE mine WITH SECURITY_ENFORCED
```